**When a tool name doesn't match, we send back "unknown tool." Is there better wording for Claude Sonnet 5.5?**

Yes: state the exact name you expected. Return a `tool_result` block with `is_error: true`, and spell out the correct tool or parameter name in its text. If the model asked for `bash` and your declared tool is `Bash`, the message could read:

```text
No tool is named "bash". The expected name is "Bash".
```

Given that, Claude Sonnet 5.5 usually corrects the call on its next turn, though not every time. These near misses are occasional and involve letter case or a slightly different parameter name. Where the match is unambiguous, your harness can also simply accept the call.